**Q: We already have Copilot. Isn't Claude Code basically the same thing?**

They do different jobs. Copilot autocompletes lines of code. Claude Code is an agent, meaning that it carries out work toward a task you describe: it reads files, runs commands, and makes edits across multiple files. For example, you could tell Claude Code "the tests in `auth_test.go` are failing — figure out why and fix it," and it can read the relevant files, run commands, and edit the code that needs to change, with permission prompts gating the edits and the shell commands. If what you want is help with a whole task and not the next line, Claude Code is the agent-style tool for it.